# Review of a rollout checklist for a Claude Enterprise MCP tunnel

A platform team drafted this checklist for an MCP tunnel installed on two Kubernetes clusters, in front of one MCP server:

```
1. Engineer creates a connector for each cluster.
2. Turn on Tunnel OAuth configuration when adding it.
3. Run one tool call and check one cluster's log.
4. Treat any 401 as a failure.
```

**Item 1.** Both the role and the count need fixing. An Owner adds the custom connector in claude.ai, and the engineer's part is to hand over the connector URL, the authentication settings to choose and any OAuth client ID. One MCP server needs one connector, so the second install skips it.

**Item 2.** In the standard steps under **Organization settings > Connectors**, the Owner leaves **Tunnel OAuth configuration** off before clicking **Add**. Setting that configuration is the path for a specific case: the authorization server is inside your network or its source-IP allowlist blocks Anthropic, and it has a tunnel route but no split metadata.

**Item 3.** Spell out the test. A member signs in by clicking **Connect** on the connector in their claude.ai connector settings, then asks Claude to use one of its tools. Because two clusters are involved and this procedure names no single install to test, read the log of `mcp-proxy`, the stack's proxy, on both. Repeat the call until each cluster shows a new `request completed` line.

**Item 4.** A `401` in `status` before sign-in is normal. Success is `200` or `202` at the time of the request, while a missing line or another status for the call means finding where the request failed.